**One API field, several SDK spellings**

Receiving tool-input fragments as soon as they are generated, on a streamed Claude API request, is a per-tool setting. The Claude SDKs for Go, Java, Ruby, C# and PHP place it on the tool param type, where it appears as `eager_input_streaming:`, `'eagerInputStreaming' => true`, `.eagerInputStreaming(true)` or `EagerInputStreaming`. A Ruby tool written as a `BaseTool` subclass uses a declaration instead: `tool_options eager_input_streaming: true`. Turning it on removes the API's validation of that input.